**Can I find out that the Sentry login has lapsed before a fix run dies on it? I assume there's an event for that.**

Your assumption is correct. The Sentry autofix quickstart in `anthropics/claude-quickstarts` keeps its Sentry OAuth credential in a Claude Managed Agents vault, which is how sessions reach the Sentry MCP server. A refresh of that credential can fail, for example when the grant is revoked.

The quickstart's `CLAUDE.md` suggests registering a webhook for `vault_credential.refresh_failed`. With it, a failed refresh reaches a person before the session for the next Sentry issue fails on it. This alert is an optional extension that you add after the base fix loop works.